**Q: Which models can a Claude Managed Agents agent use, and where do settings like speed and effort go?**

A: The `model` field accepts any Claude 4.5-family or later model. It can be a string such as `"claude-opus-5-5"`, or an object that carries extra settings:

```json
{"id":"claude-opus-5-5", "speed":"fast", "effort":"high"}
```

The object has three optional settings. `speed` takes `"fast"` for fast mode, which is available on Opus 5.5, Opus 5 and Opus 4.8 only. `effort` takes `low`, `medium`, `high`, `xhigh` or `max`. `inference_geo` takes `"us"` or `"global"`. The response stores the object with defaults filled in, namely `speed: standard` and the model's default `effort`.